# Questions and answers: what the daily legal brief picks up

These answers describe the daily mode (`/brief daily`) of the `/brief` skill in the legal plugin of Anthropic's anthropics/knowledge-work-plugins repository. Every check happens only if the tool in question is connected.

**Which emails count as legal-relevant?**
The skill gives Claude six categories: new contract requests or review requests; compliance questions or reports; responses from counterparties on active negotiations; flagged or urgent items from the legal team inbox; external counsel communications; and regulatory or legal update newsletters.

**Does the scan cover messages sent overnight?**
Yes, when chat is connected. Claude is told to check overnight messages in legal team channels, as well as direct messages requesting legal input and any escalations or urgent requests.

**Are particular chat topics named?**
The skill lists contract, compliance, privacy, NDA (non-disclosure agreement) and terms as legal-relevant topics whose mentions should be scanned.

**How far ahead does it look for expiring contracts?**
In the CLM, the contract lifecycle management system, the window for approaching expiration dates is the next 30 days. The same check covers contracts awaiting review or signature and newly executed agreements.

**What comes from the CRM?**
From the customer relationship management system, Claude is to pick up two things: deals moving to stages that require legal involvement, and new opportunities flagged for legal review.

**Is the brief legal advice?**
No. The skill assists with legal workflows, and its briefings should be reviewed by qualified legal professionals before being relied upon.